A release manager named Tomasz is adding an automated security check to his team's pipeline. Developers have asked how long they will wait on it, and he wants a realistic answer before he turns it on.

For the Claude Security GitHub Action, the CI form of the Claude Security plugin for Claude Code, the time depends on which kind of scan runs. A pull request review looks only at one pull request's changes. It takes minutes to tens of minutes, depending on the size of the pull request. A scheduled scan covers the whole repository and takes minutes to hours, depending on the size of the repository and on the model.

Tomasz can tell developers that a review lasts minutes to tens of minutes, and he can plan for the full scan possibly running for hours. The sample pull request workflow sets `timeout-minutes: 240` on each of its jobs.